Assigning Claude Code costs to the teams or projects that incurred them begins with knowing who spent what, and when. Daily records that pair an actor (a user's email address or an API key name) with estimated per-model costs in cents USD also reveal spending patterns across days. Organizations get those records from the Claude Code Analytics API, which covers usage on the Claude API and excludes Claude subscription-plan sign-ins.